EFS (Enterprise Frontier Safeguards) has an eligibility limit on Google Cloud's Agent Platform, where it is in beta. If a company holds a Business Associate Agreement (BAA) with Anthropic, EFS is not currently available to its organization on that platform. The limit is triggered by an agreement with Anthropic specifically. A BAA with the cloud provider falls under a different rule: it does not permit using EFS for traffic that includes protected health information (PHI).